Anthropic's July 2026 article on the AI cybersecurity platform Outtake says that bad actors can mask malicious use of AI behind seemingly benign purposes, even where strong safeguards and controls exist. It gives three examples: code generation platforms can create convincing login portals, agentic go-to-market tooling can power the distribution of phishing attacks, and image generation can spoof identity. Outtake's founder and CEO, Alex Dhillon, is quoted: "The average attack is not only executed faster because of AI, but it also captures deeper access due to AI".